**Q: Once an MCP feature is finally removed, I suppose its line in the deprecation list just gets deleted?**

It gets moved rather than deleted. The Model Context Protocol's deprecated registry (`deprecated.mdx`), defined by SEP-2596 (Final, created 2026-04-17), is the page that lists features in the Deprecated state. A deprecation adds a row to it. A removal takes that row and moves it to a Removed section of the same page, with a link to the changelog entry for the removal.

Because the rows are kept, the page does two jobs: it shows what is on its way out and by when, and it serves as the historical record of features that have been removed.